CA expiry applies to all three certificate options for MCP tunnels in Claude Enterprise. CA means certificate authority, and replacing it in time is your task under a setup token, under your own CA, and under your own server certificate. This includes the setup token case, where the tunnel stack's setup component created the CA in the first place.